The Connectors directory in claude.ai, at claude.ai/customize/connectors, is where Google Drive gets connected to Claude. Find **Google Drive** there and select it to open its page. The page shows one of three buttons, **Connect**, **Connect to Claude**, or **Add**; select the one that appears. Then sign in to a Google account and grant the requested permissions. Once sign-in finishes, Google Drive is in the list of your connectors and has no **Connect** button. On Team and Enterprise plans, an Owner must first add Google Drive for the organization.